Suppose an institution allows an AI tool for unpublished research but not for patient data. A scientist still has to judge a script holding a password or API key, a possibly patentable result, controlled-access human genomic data, unpublished data emailed by a collaborator, a rare disease table lacking names but keeping ages and dates, a screenshot of an error with patient sample IDs visible behind it, and the lab's own mouse cell line results free of outside agreements. These seven cards make up the sorting exercise in the Claude Academy beta course AI Fluency for Scientists.